**Gateway policy approval and `claude -p`**

*I ran `claude -p` after our Claude apps gateway policy changed, and it worked with no prompt. That counts as approving the new settings, right?*

It doesn't. A non-interactive Claude Code run can't show the security approval dialog, which asks a developer to accept settings such as hooks that the gateway pushes. That covers `claude -p`, an Agent SDK session, and a session in Claude Desktop's Code tab.

Such a run applies the pushed settings for that run only and doesn't record them as approved. Your next interactive Claude Code session will still show the dialog, and you'll have to answer it there.